# Code review: a maintenance script for Managed Agents memory stores

The Python SDK script below maintains memory stores, the beta Claude Managed Agents feature that persists memories across sessions. It should inventory every store, print a memory's latest text and remove that stale memory. `client` is the API client, `store` is a store and `mem` is a live memory.

```python
for s in client.beta.memory_stores.list():
    print(s.id, s.name, s.archived_at)

versions = client.beta.memory_stores.memory_versions.list(store.id, memory_id=mem.id)
latest = versions.data[0]
print(latest.content)
client.beta.memory_stores.memory_versions.redact(latest.id, memory_store_id=store.id)
```

**The inventory is incomplete.** Archived stores are left out of the workspace listing unless requested, so the printed `archived_at` field reveals none of them. Pass `include_archived=True`. Ports of this script would use `includeArchived` (Java, PHP) or `IncludeArchived` (C#, Go).

**The text comes from the wrong call.** A memory version is the immutable snapshot saved on each change. Retrieving an individual version is what returns the full `content` body, in addition to the fields the list provides.

**The redact call can't work.** `latest` is the current head of a live memory, and such a version cannot be redacted until a newer version is written or the memory is deleted.

**Redact is also the wrong tool.** The goal is to prune a stale memory so the store stays below its 10,000-memory limit. That job belongs to `DELETE /v1/memory_stores/{memory_store_id}/memories/{memory_id}`.

Revised script:

```python
for s in client.beta.memory_stores.list(include_archived=True):
    print(s.id, s.name, s.archived_at)

versions = client.beta.memory_stores.memory_versions.list(store.id, memory_id=mem.id)
latest = client.beta.memory_stores.memory_versions.retrieve(
    versions.data[0].id,
    memory_store_id=store.id,
)
print(latest.content)
client.beta.memory_stores.memories.delete(mem.id, memory_store_id=store.id)
```